**Where settings go when the repository isn't trusted**

The host config directory is what a Claude Code self-hosted runner snapshots at startup and seeds every session from. Its `settings.json` is the place for settings that sessions require once the repository's own `permissions.allow` and `additionalDirectories` are being ignored, and any `additionalDirectories` paths in that file should be absolute. This arrangement applies when the runner, part of the self-hosted environments public beta for Team and Enterprise plans, runs with its on-by-default `--trust-workspace` flag set to `false`.